**Q: If my product has too many variants for commerce-agents, I'll get an error and can fix it then, won't I?**

A: No, and that is the trap. In Anthropic's commerce-agents repository, product details return every variant of a family (a product with options) inside one fenced result, which is capped at `max_fenced_chars`. The default cap is 12,000 characters. Past it, the result is cut short with no error, so nothing alerts you that variants are missing.

Each variant's compact row runs 70 to 120 characters, which means a family holds up to about sixty variants. The backends guide, `docs/backends.md`, says to check your largest family against the cap yourself. A matrix that is too large should be served as one family per leading option.